After a merger, a property-management company moves its tenant-email drafting service from a direct Anthropic account to Microsoft Foundry. The developer starts writing a helper that rewrites the model name for each host, assuming that every cloud wants its own prefix.

For Claude Opus 4.8, that helper is unnecessary on most platforms. One model ID, `claude-opus-4-8`, identifies it on five of them:

- Claude API
- Microsoft Foundry
- Claude Platform on AWS
- Claude Models on Google Cloud (Google managed)
- Claude Models on Google Cloud (Anthropic managed)

The service can therefore keep `claude-opus-4-8` as its model value after the move to Microsoft Foundry. Amazon Bedrock is the exception: there the ID is `anthropic.claude-opus-4-8`, or `global.anthropic.claude-opus-4-8` on Amazon Bedrock (bedrock-runtime). Claude Platform on AWS is a separate platform from Amazon Bedrock and uses the unprefixed ID.